"Assessment and wrap up" is the closing part of the Claude Academy course "Introduction to Model Context Protocol", whose subject is the Model Context Protocol (MCP). It contains the quiz "Final assessment on MCP" and, after it, the lesson "MCP review". The last item in the course outline is a completion badge, listed after the review lesson.